**How to add your own tool to the async multi-agent recipe**

The Claude Cookbook recipe "Async multi-agent orchestration" (June 2026) is a skeleton built on the Anthropic Python SDK and `asyncio`, with `claude-opus-4-8` as its model. Four pieces carry over to real work: the `Hub` class (inboxes for messages between agents), the `run_agent` function, and two runners, `run_team` for a fixed N-agent team and `run_spawn_lead` for subagents spawned on demand. You supply the task and the tools.

**Step 1. Define the tool** with a name, a description and an input schema. This example counts words:

```python
COUNT_WORDS = {
    "name": "count_words",
    "description": "Count the words in a text.",
    "input_schema": {
        "type": "object",
        "properties": {"text": {"type": "string"}},
        "required": ["text"],
    },
}
```

**Step 2. Write a handler.** The recipe's handlers are async functions that take the tool call block and return a string.

```python
async def dispatch_count(block) -> str:
    return str(len(block.input["text"].split()))
```

**Step 3. Register both.** The definition goes into the `tools` argument of `run_agent`, and the handler goes into `extra_dispatch` under the tool's name. The lead in `run_spawn_lead` already receives the lifecycle tools (`SUBAGENT_TOOLS`) and the messaging tools (`BASE_TOOLS`), and its dispatch map already links `create_subagents`, `get_status` and `kill_subagents` to `_create`, `_status` and `_kill`. Keep those entries and append yours:

```python
await run_agent(
    hub,
    "lead",
    system="You are the lead.",
    first_user_turn="Your task here.",
    tools=[COUNT_WORDS, *SUBAGENT_TOOLS, *BASE_TOOLS],
    extra_dispatch={
        "create_subagents": _create,
        "get_status": _status,
        "kill_subagents": _kill,
        "count_words": dispatch_count,
    },
)
```

To give the tool to helpers, edit the `run_agent` call inside `_create`, which passes `tools=[SLEEP, *BASE_TOOLS]` and `extra_dispatch={"sleep": dispatch_sleep}` in the demo.